**Reference card: valid and invalid scoring setups for hill-climbing a Claude app**

Hill-climbing, as run by `/claude-api hillclimb`, repeats a loop of evaluating a Claude-powered app on fixed cases, reading failures and changing the app. The loop is only as good as its score. An eval may execute without any error and still mislead, and iterating on a broken measurement is worse than not iterating: the improvement is an artifact, success is announced, and nothing worthwhile ships.

| Setup | Verdict |
|---|---|
| Transcript and grade for a case come from one model call | Valid |
| One call is graded and a separate call supplies the transcript | Invalid, because the score belongs to a different sample |
| A case that passed only on a retry is counted as a fail | Valid, and the default |
| A case that passed only on a retry is counted as a pass | Valid only if the app's developer chose that rule |
| The metric is the outcome being improved | Valid |
| The metric is a behavior assumed to correlate with the outcome | Conditional, as described below |

**Retries.** The default is called strict per-attempt scoring. It applies to any runner that re-attempts failed cases.

**Proxies.** A behavioral proxy is a stand-in such as "the agent called the search tool" used in place of "the answer was correct". It is acceptable when the real outcome is too expensive to measure in every round, provided that you say so at the start and run the winning version once on the real eval when the climb ends.